**Keys come from the API, the expected origin does not**

A verifier of the beta Access Transparency transparency log needs public keys and an expected origin, the log name that each signed checkpoint carries. It builds the origin itself, in the form `axt.anthropic.com/<organization UUID>`. The keys can be fetched from the Compliance API with the `x-api-key` and `anthropic-version` headers. The JSON reply has `log_keys`, a `type` that is always `transparency_log_keys`, and an `origin` that is for information only and must not serve as the comparison value. The endpoint is `GET /v1/compliance/transparency_log/keys`.